A developer maintaining an MCP (Model Context Protocol) server that already depends on v1 of `@modelcontextprotocol/sdk`, the TypeScript SDK, has a dedicated reference in Anthropic's `anthropics/skills` repository on GitHub. New servers should not follow it and should use the v2 guide. The v1 reference is the Node/TypeScript MCP Server Implementation Guide, stored in the mcp-builder skill at `skills/mcp-builder/reference/node_mcp_server.md`.